**Q: Our agent passed its tests, but approval to launch keeps dragging. What usually goes wrong at this stage?**

Anthropic's forward deployed engineering (FDE) team names two failure modes that are still common at go-live, Phase 4 of its playbook for taking an agent from idea to production. Abby Sticha describes them in the December 7, 2026 article "How Anthropic's engineers turn ideas into AI agents."

The first is having no single decision owner. Several stakeholders each hold part of the decision, so go/no-go stalls with no one able to make the call. The second is that operations are not ready: there is no named owner, rollback trigger, or trained team yet. In regulated settings, the governance documents may also not reflect the new process.